**Listing and token rotation for session repositories**

Listing and token rotation are two operations that Claude Managed Agents (beta) offers on a session's GitHub repository resources once the session exists. Listing returns the resources attached to the session, each with the `id` used for updates. Rotation replaces a repository's authorization token, the GitHub token that serves for cloning and pushing. Both work while the session is running. Neither alters the set of mounted repositories, which can be changed only by creating a new session.